To preserve the `values.yaml` and `rendered.yaml` of a Helm install you already run, start a fresh directory before adding another MCP tunnel stack for Claude Enterprise. Three things in the added install share one name: the Helm release, the namespace, and the certificates' Secret. You set the first two, and the Secret follows. That shared value is the new install name, for instance `mcp-tunnel-3`.